A field technician has only a blurry screenshot from an accountant whose Microsoft login in Claude keeps failing. He needs the real error text, and the accountant's teammates use other operating systems.

The local Microsoft 365 connector, which Claude Desktop on 3P runs as a process on each device, writes its sign-in and Microsoft Graph errors to its own file, `mcp-server-office365-builtin.log`. The file sits in the Claude Desktop logs directory:

* macOS: `~/Library/Logs/Claude-3p/`
* Windows: `%LOCALAPPDATA%\Claude-3p\logs\`
* Linux: `~/.config/Claude-3p/logs/`

The same directory holds `main.log`, where configuration parsing and connection lifecycle messages appear. A failed login sends the technician to the connector's own file, while a question about whether the app accepted the configured entry sends him to `main.log`.